Tomás is experimenting with Claude Code plugins and plans to run the pane of uncommitted changes in a setup that lacks the piece that records analytics events. Will the pane break or behave differently?

It will work the same. The pane is the `diff` mod, the Claude Code plugin behind `/diff`, and its hooks are functions of the form `($, e, next)`. Among its calls are `$.telemetry.log` and `$.telemetry.mark`. The name `$.telemetry` is the noun of a different plugin, the `telemetry` mod, which lets a built-in or official plugin record an event as a first-party analytics row.

Where `$.telemetry` is absent, the `diff` mod's rows are dropped and nothing else changes. Tomás loses only those rows. The `telemetry` mod itself sends nothing wherever Claude Code's analytics are off.